Claude Sonnet 5.5 was tested as a pre-release build in Anthropic's benchmark runs of September 24, 2026, which appear in the Claude Platform guide to optimizing for cost and intelligence. In those runs, no attempt was answered by a fallback model, meaning a different model standing in for the one under test. The results from that date therefore reflect the pre-release Claude Sonnet 5.5 build's own answers.